**Compiling the TypeScript MCP client into an executable file**

Turning `index.ts` into a runnable `build/index.js` takes two actions in the TypeScript tutorial for building a Model Context Protocol (MCP) client: compile the code, then mark the output as executable. A single script chains both, with `tsc` first and a `chmodSync` call with mode `755` second:

```json
"build": "tsc && node -e \"require('fs').chmodSync('build/index.js', '755')\""
```

This entry belongs under `"scripts"` in `package.json`. The same file also has to contain `"type": "module"` at its top level.